Sharing decides the timing of token cleanup after an install leaves a Claude Enterprise MCP tunnel. If a second install uses the same connect token, the token stays through the whole removal, and you finish by replacing it on the second install. A connect token that belonged to the departing install alone is revoked, as is any setup token it received. An Owner does that, looking the tokens up by name on the tunnel's page.